When a team decides which upgrades of its Claude API client to review, major releases are not the only ones worth checking. In the Anthropic Python SDK, some backward-incompatible changes may arrive with just a minor version bump. These are limited categories: type-only changes that leave runtime behavior unbroken, changes to undocumented internals, and changes that most users are not expected to feel. Apart from such exceptions, the `anthropic` package generally numbers its releases by the conventions of Semantic Versioning 2.0.0, known as SemVer.